**I put my article in a `text` field inside the document's `source`, like a normal text block. Is that the correct key for citations?**

The key is `data`. In the Claude API, an inline plain text document uses `"text"` as the value of the source's `type`, and the content itself goes in `data`, next to a `media_type` of `text/plain`:

```json
{
  "type": "document",
  "source": {
    "type": "text",
    "media_type": "text/plain",
    "data": "Plain text content..."
  },
  "title": "Document Title",
  "context": "Context about the document that will not be cited from",
  "citations": {"enabled": true}
}
```

The `citations` object sits on the document block, outside `source`, and turns the feature on. Both `title` and `context` are optional. They are passed to the model, but citations don't draw on them, so anything you want quoted belongs in `data`.